An IT administrator at an investment firm keeps an inventory of everything colleagues install, and the finance team has asked to add a Carta integration to Claude. She wants to record each component, including any part that runs around the tools Claude uses. The Claude marketplace listing for the Carta Investors plugin shows one such component: a hook, meaning a step tied to a particular event. It is a PreToolUse hook, and the listing says that it "Runs before a tool call". In her inventory, this hook sits beside the plugin's skills, such as carta-audit and carta-co-investors, and its /portco-financials-and-kpis-review command. She can also note that the plugin's skills are described as write-capable and that they work via the Carta MCP server.